`https://api.anthropic.com/v1/organizations` is the base URL for sensitive actions in the Admin API, the requests in a Claude Console organization that can change access, weaken protections or move data. A short path such as `POST /invites` expands against that base:

```
POST https://api.anthropic.com/v1/organizations/invites
```

Exactly one sensitive action sits elsewhere. The data controls request for a single user profile is not under `/v1/organizations`; its path begins with `/v1/user_profiles`.